Someone who runs evening coding classes for beginners asks what matters most in a tool that lets newcomers build software without learning to program first. Michele Catasta, President & Head of AI at Replit, points to the underlying AI model. Replit lets anyone build an idea in natural language with no coding experience required.

On Anthropic's Problem Solvers page, Catasta said: "To remove the barrier of entry to coding, the model makes the difference. Anthropic continues to have the best coding models on the market." The ranking is Catasta's judgment as an Anthropic customer and partner, and the quotation names no particular model version. It matches Replit's own choice, since the company picked Claude in early 2024 for its coding capabilities.